A lab manager looks after the software that his research group uses. Before he recommends a figure-making add-on for Claude to his colleagues, he wants the exact names of the tools that it brings with it.

The BioRender connector's page in the Claude marketplace lists six tools:

- `search-biorender`
- `render-figure`
- `custom-figure-get-preview-job`
- `custom-figure-create-session`
- `custom-figure-get-session`
- `custom-figure-confirm-preview`

Four of the six names begin with `custom-figure-`, and the other two are `search-biorender` and `render-figure`. The listing gives the tools by name and describes the connector as a whole: it lets users search BioRender's library of scientific templates, find their own files, and generate custom first-draft figures with AI. The manager can copy these six names into his notes for the group.